**Q: I'm starting a Python project and want to call Claude. Is there an official library, and will it work if we later move to a cloud provider?**

Yes. The Anthropic Python SDK gives Python applications access to the Claude API. You can write synchronous code or asynchronous code with it, and it supports streaming, where a response arrives in pieces. For cloud providers, it has integrations with five platforms: Amazon Bedrock, Claude Platform on AWS, Claude Models on Google Cloud (Anthropic managed), Claude Models on Google Cloud (Google managed), and Microsoft Foundry. AWS and Google Cloud each appear twice in that list, under separate integrations, so find out which one your team means.